**What does the lone dash in `-key-file -` do on `cma-server-admin`, and can I point the CLI at our server's own address instead of localhost?**

The dash goes with piping in the server API key. For the environment key commands of self-hosted Claude Managed Agents, `ANTHROPIC_API_KEY` holds the server API key and you `echo` it into the command:

```bash
echo "$ANTHROPIC_API_KEY" | ./cma-server-admin list-keys \
  -base-url http://127.0.0.1:8400 -env env_01595EKxaaTTGwwY3kyXdtbs -key-file -
```

`mint-key`, `list-keys` and `revoke-key` share those three flags: `-base-url`, `-env` (the environment's ID) and `-key-file`. The address `http://127.0.0.1:8400` works while the port-forward to the server keeps running in another terminal. If you reach the server at a different address, pass that address as `-base-url`, and no port-forward is needed.